**Making locally managed keys the only ones that work**

Rafael has moved every service key into the secrets file on his team's proxy and rotates them there. Older copies saved in the organization's settings keep confusing him about which key a Claude Tag request from Slack used.

A self-hosted Agent Proxy, which adds credentials for sessions in a self-hosted environment, accepts secrets from the organization's settings by default. Rafael can set it to refuse them. Anthropic then refuses requests through that proxy that need any of these:

- saved secrets
- header values set in a rule
- tokens for an OAuth sign-in
- tokens made from a saved private key or service account key

Credentials that use a secret reference, an id pointing to a secrets-file entry, still work. The proxy also still gets the Anthropic API tokens it keeps for runners and sessions. Before switching, Rafael checks which connectors depend on OAuth.